`Anthropic` is the NuGet package that contains the Anthropic C# SDK, the library for calling the Claude API from C#. One command adds it to a project:

```bash
dotnet add package Anthropic
```

The library has a single stated platform requirement, which is .NET Standard 2.0 or later. Once the package is installed, code imports its client with `using Anthropic;`.